A university lab manager, Tomás, wants students to stop choosing models by name in Claude Code. He empties the allowlist and switches on enforcement, expecting the second key to govern the Default choice as well:

```json
{
  "availableModels": [],
  "enforceAvailableModels": true
}
```

Only half of that file does anything. `availableModels` is Claude Code's allowlist of named models, and an empty list, `availableModels: []`, blocks named model selections. `enforceAvailableModels`, the key that normally extends the allowlist to the Default option in `/model`, has no effect when the list is empty. If stopping selection by name is all Tomás needs, the empty list does it and the second line is inert. If he wants the allowlist to cover Default too, he needs a non-empty `availableModels` list alongside `enforceAvailableModels: true` in managed settings.